A `431 Request Header Fields Too Large` or `413 Request Entity Too Large` response is how a server or intermediary refuses headers that exceed its limits. An MCP client on Streamable HTTP can meet either one, since deployments may cap header size, and it SHOULD handle both gracefully. The guidance is stated in SEP-2243, the header standardization proposal created 2026-02-04, which relies on these HTTP codes rather than defining a limit. That proposal has Final status and does not reflect protocol changes made since.